A graduate student named Amara has six stockings to fill on a tight stipend. She worries that she'll fall for a wonderful suggestion, look up the price, and have to cross it off. The way to avoid that with Claude is to state the budget upfront, in the same message that describes the people. Either form works: a per-person figure such as "$50 per person," or a per-item range such as "$15-20 per item." Claude then filters its suggestions to fit, which prevents great ideas she can't actually use. Amara could write: "Help me think through stocking stuffers for my family. My budget is $15-20 per item," followed by a line on each relative's age and interests.